The Code with Claude Code of Conduct binds sponsors and Anthropic's own people at the 2026 conference. Sponsors and their staff must not use sexualized images, activities or other material at any conference-associated booth, session or event. Anthropic's event organizers and staff will not use sexualized clothing, uniforms or costumes, or otherwise create a sexualized environment, and Anthropic staff are held to the same standard as all other participants.